Everything worked on Aiko's laptop while the service was bound to a loopback address. Once she deployed her company's Claude sign-in service behind a load balancer, it refused to start, though she had assumed it would learn its address from the balancer's headers.

The Claude apps gateway needs `listen.public_url` in `gateway.yaml`. This field is the externally visible `https://` origin, used to build the identity provider's `redirect_uri` and the discovery metadata. Boot fails without it whenever `host` isn't a loopback address, because the gateway doesn't derive its own origin from `X-Forwarded-*` headers, which clients can spoof.

```yaml
listen:
  host: 0.0.0.0
  public_url: https://claude-gateway.example.com
```

The same field is also required to enable telemetry, so Aiko needs it for that step too.